**`defaultEnabled: false` in cloud Cowork sessions**

Claude Code ignores `defaultEnabled: false` when it loads a synced plugin, one turned on for your claude.ai account, in a cloud Cowork session started from a claude.ai chat. The value therefore doesn't keep the plugin off in that kind of session. To keep it off there, turn the plugin off for your account on claude.ai. That option doesn't apply when your organization requires the plugin.